A construction firm that uses a project-planning product wants to keep its Claude assistant but stop having retained conversations go to its own bucket. The vendor's developer is about to switch off the firm's Amazon Bedrock project enrollment first and fix the request code later.

The order should be reversed. The firm is leaving Enterprise Frontier Safeguards (EFS), and the same two steps apply when an end customer loses approval. First, send the firm's requests without a project. Second, disable the enrollment:

```bash
aws bedrock put-trusted-access-program-project-enrollment \
  --program-identifier anthropic-efs \
  --project-identifier "$PROJECT_ID" \
  --opt-in disabled \
  --region us-east-1
```

Once that is done, any request still naming the project can fail with a 400 error, which is why the traffic moves first. The vendor also tells the firm what changes: without EFS, Amazon stores and reviews its retained requests.